**Getting deploy questions answered without a tag**

A team that wants a certain type of question handled without anyone typing a mention can set that up with one message posted in the channel itself. The message names the kind of question and asks Claude to remember it:

```
@Claude remember for this channel: answer questions about the deploy process without waiting to be tagged
```

From then on the rule covers messages from every member there, because Claude Tag stores it in that channel's memory.